# Claude Desktop releases of September 8 to 13, 2026

Four Claude Desktop releases appeared in this six-day period, and their changes ranged from system requirements to small preferences.

The first, v1.49585.0 on 2026-09-08, raised one requirement and dropped another. Its runtime moved to Electron 44 (Chromium 152), and Macs needed macOS 13 Ventura or later from then on. Local Code sessions that do not use a worktree stopped requiring Git, which meant that Windows users could start a session without Git for Windows (Git Bash). The same release dealt with the 5-hour limit in Code: messages held after the limit was hit began to send on their own at the reset, and users kept the ability to edit, cancel, or send them early.

Two days later, v1.52386.0 (2026-09-10) let Code users decide how new sessions open. The default transcript view could be Normal, Thinking, or Verbose, chosen under Settings > Claude Code or taken from the current view through a session's Transcript view menu. The desktop app and claude.ai share the choice.

The Cowork change in v1.52386.3 (2026-09-11) applied only to accounts where scheduled tasks had begun moving automatically to the cloud. Previously the app attempted the move at once and, if the attempt failed, waited hours. The new behavior was to pause about a minute after the computer wakes and to check again each minute while offline.

The period closed with v1.52386.6 (2026-09-13), which brought the bundled Claude Code CLI to version 2.1.270.